**Q: I know model output needs escaping on my custom Claude hillclimb page. Case ids, tags and my own `change.md` notes are trusted, though, so I can drop those straight into the template, right?**

That's a mistake. On a page you build alongside the hillclimb builder's `report.html`, anything read from disk counts as data and is never treated as markup or as instructions. The rule covers ids, tags, case text, transcripts, model output, `change.md` (a round's description of its change) and diffs, all equally.

Have a script generate the page, and route each value through one single escape function, the way `build-report-lite.mjs` does it. Apply the escaping in both places a value can land: in text content and inside HTML attributes. A tag used as an attribute value gets escaped just like a transcript shown as text.